Daily brief and daily recap are two skills that Jared Sires built at Anthropic to bookend his calendar. Each morning the daily brief skill reads his calendar, runs a web search on whoever he is meeting and produces talking points before the first call. It connects to Google Calendar and CRM (customer relationship management) data through MCP (Model Context Protocol) servers. At the end of the day, the daily recap skill pulls from Google Docs and meeting notes to draft follow-up emails. Anthropic described both on June 5, 2026.